**Pattern: one factory function for four Claude clients in PHP**

A PHP library that ships to several customers may have to reach Claude through the Claude API, Amazon Bedrock, Google Vertex AI or Microsoft Foundry. The Anthropic PHP SDK has a separate class for each, and the classes are not built the same way. A small factory keeps the differences in one place:

```php
use Anthropic\Client;
use Anthropic\Bedrock\MantleClient;
use Anthropic\Foundry;
use Anthropic\Vertex;

function makeClient(string $platform)
{
    return match ($platform) {
        'api' => new Client(),
        'bedrock' => new MantleClient(awsRegion: 'us-east-1'),
        'vertex' => Vertex\Client::fromEnvironment(
            region: 'global',
            projectId: 'my-project-id',
        ),
        'foundry' => Foundry\Client::fromEnvironment(
            baseUrl: 'https://<resource>.services.ai.azure.com/anthropic/v1',
        ),
    };
}
```

The first two arms use `new`. The last two cannot, because `Vertex\Client` and `Foundry\Client` keep their constructors private and expose the static `fromEnvironment()` method.

No arm contains a secret. `Client` picks up `ANTHROPIC_API_KEY` or another configured credential, for example an `ant auth login` profile. `MantleClient`, which talks to Bedrock's Messages-API endpoint, reads AWS credentials from the environment. The Foundry client reads `ANTHROPIC_FOUNDRY_API_KEY` and requires either `baseUrl` or `resource`.

Composer has to supply more than the base install of `"anthropic-ai/sdk"` and `"guzzlehttp/guzzle"`: the Vertex arm depends on `google/auth` and the Bedrock arm on `aws/aws-sdk-php`.

The factory does not hide model naming. Callers on Bedrock pass IDs with the `anthropic.` prefix, such as `'anthropic.claude-opus-5-5'`, and cannot request Claude Opus 5.6, Claude Sonnet 5.6, Claude Fable 5.2 or Claude Mythos 5.2 from `MantleClient`.